**What if a vault can't handle my service's auth?**

*In Claude Managed Agents, vault credentials don't suit one of my services. Must I stand up a public endpoint that proxies for the agent?*

No public endpoint is needed. Register a custom tool, a tool whose calls your application handles. The exchange runs like this:

1. The agent emits an allowed `agent.custom_tool_use` event; you read its `evaluated_permission` to see that it is allowed.
2. Your orchestrator, which already holds the credential, executes the call.
3. It returns `user.custom_tool_result` over the same authenticated event stream.

Nothing is exposed publicly, and the sandbox never sees the secret. A typical case is a self-hosted sandbox, where the `environment_variable` vault credential type is not yet supported.